Commenting `@claude steward unmute` on a GitHub pull request doesn't always bring back the progress comments of PR Steward, the Claude agent that works on pull requests. The command leaves PR Steward muted when a personal setting was already on at the moment it started on that pull request. That setting is on claude.ai under **PR Steward** in **Settings > Code**, and it is the **Mute Steward's progress comments** switch.